**We've had `ANTHROPIC_CUSTOM_HEADERS` set on our servers for ages, and our Go service only started honoring it after the SDK upgrade. What changed?**

The Anthropic Go SDK widened when it reads that variable. In v1, `ANTHROPIC_CUSTOM_HEADERS` and `ANTHROPIC_WEBHOOK_SIGNING_KEY` were read under one condition only: neither the environment nor a profile on disk held a credential. If your servers also set `ANTHROPIC_API_KEY`, v1 skipped both variables.

Starting with v2, the major version that uses Claude API version `2026-10-21`, both variables apply to every client built by `anthropic.NewClient`, wherever its credential comes from. Review their values in each deployment when you upgrade, since settings that v1 ignored now take effect.